**Claude Whiteboards, Claude Sheets, and Claude Data: the launch**

Claude Whiteboards, Claude Sheets, and Claude Data are three products in the Claude apps that Anthropic announced on November 10, 2026. Whiteboards, a shared board where a team brainstorms with Claude, and Sheets, a spreadsheet Claude builds and edits with the user, launched in beta that day. Claude Data was not entirely new: it is the former Claude Dashboards, made generally available under a new name. All three are available on all paid plans.